**Q: How much detail does TreppMCP's data go into? Leases? Watchlist status?**

Both are included. TreppMCP, the connector that Trepp lists on the Claude marketplace, has a data layer covering commercial properties, loans, CMBS (commercial mortgage-backed securities) deals and bonds. Within it, users can drill into financials, occupancy, leases, loan terms, servicing and watchlist status, collateral exposure and bond-level detail. This drill-down sits alongside two other abilities of the data layer, which are resolving a property by address and screening populations by criteria such as geography or property type.